Too much reasoning on a simple task, or too little on a hard one, is something a developer can tune on Claude Fable 5.2. Turning thinking off is not among the options, because the adaptive thinking of `claude-fable-5-2` stays on for all requests. What can be changed is how deep the thinking goes, and the control for that is the effort parameter, which starts from `high` on the Claude API.